**We're expanding into new regions. Am I right that Webflow's localization only covers translating the text?**

Translation is only one part of it. Webflow localizes design, translation, and SEO, and it handles the three in a single workflow. The stated payoff, according to Webflow's listing on the Claude Marketplace, is that regional launches go live without the team rebuilding each site. The listing presents this capability under the goal of reaching new markets.